**The `message` object returned by the Claude Messages API**

A successful (HTTP 200) call to `POST /v1/messages` on the Claude Messages API returns one JSON object. In the example response, `type` is `"message"` and `role` is `"assistant"`. The object has eleven top-level fields: `id`, `container`, `content`, `diagnostics`, `model`, `role`, `stop_details`, `stop_reason`, `stop_sequence`, `type` and `usage`. The `id` value begins with `msg_`. An excerpt with four of the fields:

```json
{
  "id": "msg_013Zva2CMHLNnXjNJJKqJ2EF",
  "model": "claude-opus-5-5",
  "role": "assistant",
  "type": "message"
}
```